**How can I see which chat projects people in my organization used on a particular day?**

The Claude API's beta organization analytics reference has an endpoint for this in its Apps group, called Get Chat Project Usage. You call it with a GET request:

```
GET /v1/organizations/analytics/apps/chat/projects
```

It returns activity broken down per project for a given day. Results use cursor-based pagination, meaning they come back in pages, and you move from one page to the next with a cursor, a marker for where the previous page ended. The endpoint is documented under the beta part of the API reference.